`update-deals` is the skill in MakeBox's Sales Pipeline for GoHighLevel plugin that makes changes to deals. It can move a GoHighLevel deal to another stage, change its value, owner or close date, mark it won or lost, or add a new deal. Each of these actions takes place only after approval, and the plugin's listing says the user approves the exact change.